Predictability matters when model output feeds a pipeline, when structured data is being extracted, or when an API prompt has been carefully tuned. Work of this sort generally goes better with a model that sticks to what the prompt says. Claude Opus 4.8 has that trait, called literal instruction following: because it does not stretch an instruction to other items or guess at requests nobody made, you get more precise results with less thrash.